Ten percent of the household is the level above which a single position gets flagged in a rebalance review. Each such holding is named with its percentage and the place it is held, then described as within or outside the household's reference; where no reference exists, the wording is "no stated reference on file". The 10% figure is the review's own flag, set under "Concentrated positions" in the drift-analysis template of the portfolio-rebalance-review skill in Claude for Financial Advisors.